**Which two IDs go in the URL**

Marcus is writing a script that caps his analytics team's Claude usage, and he is unsure what belongs in the last part of the URL. He wonders whether it should be a model name.

The Set Workspace Rate Limits endpoint, in the Claude API's beta organization API, takes two path parameters, both strings. `workspace_id` is the ID of the workspace being changed. `rate_limit_id` is the `id` of the organization's rate-limit entry that the overrides are set for. Marcus therefore needs the ID from the organization's entry, not a model name, and he pairs it with his analytics workspace's ID:

```
POST https://api.anthropic.com/v1/organizations/workspaces/$WORKSPACE_ID/rate_limits/$RATE_LIMIT_ID
```

Together the two IDs identify one rate-limit group in one workspace, which is all that a single request changes.